Jonah is designing a table for his Claude Enterprise organization's intranet that shows what changed in each add-on release. He needed to know what information comes back so he could choose columns.

The Get Plugin Version endpoint of the Claude API's Plugins API returns a `PluginVersion` object. An example 200 response has `type` set to `"plugin_version"` and includes `id`, `plugin_id`, `display_name`, `description`, `manifest_version`, `release_notes`, `reach`, `components`, `content_scan`, `created_at` and `created_by`. Part of it reads:

```json
{
  "display_name": "Code Review Helper",
  "manifest_version": "1.2.0",
  "reach": "contained",
  "release_notes": "Adds a review checklist for database migrations.",
  "type": "plugin_version"
}
```

For a change log, Jonah can pair `display_name` and `manifest_version` with `release_notes` and `created_at`.